**Code review: a Python helper that post-processes Claude Code output**

The submitted helper reads a file written with `--output-format json` and filters telemetry:

```python
raw = open("result.json", encoding="utf-8").read()
has_del = "\x7f" in raw

def is_long_context(model_name):
    return model_name.endswith("[1m]")

WATCHED_EVENTS = {"claude_code.safety_event"}
SERVER_LABEL = "custom"
```

**`has_del`.** This scan of the raw text misses the character. Claude Code 2.1.311 (October 26, 2026) changed `--output-format json` and `stream-json` to write DEL, C1 control and Unicode format characters inside strings as `\uXXXX` escapes. Parsed values stayed the same, so call `json.loads(raw)` and inspect the resulting strings.

**`is_long_context`.** The suffix is an unreliable signal. Version 2.1.311 removed `[1m]` and its label from model names and IDs wherever the suffix has no effect on the model. It is still accepted as input, so only code that reads it back needs attention.

**`WATCHED_EVENTS`.** Remove this entry. Claude Code 2.1.312 (October 27, 2026) stopped sending that OpenTelemetry event.

**`SERVER_LABEL`.** Matching `mcp_server.name` against `custom` now skips some servers. Since 2.1.312, fixed-URL remote MCP servers declared by plugins from the official Anthropic marketplace report their real names.

**Hook plan in the pull request description.** It proposes 40 parallel prompt hooks across sub-agents, each with a half-second `timeout`. Version 2.1.312 capped prompt and agent hooks at 24 at a time per session, counting sub-agents, plus at most 12 that have waited past their event's timeout. It also made any `timeout` below 1 second count as 1 second. Please revise both numbers.